Users in the United States who subscribe to Claude Pro, Max, or Ultra can bring their health records into Claude without paying anything on top of their plan. The service behind this is HealthEx, reached through its Claude connector. There is currently no cost for HealthEx, and the platform, which takes a Patient-First Privacy approach, is SOC2 compliant and follows the HIPAA Privacy Rule.